On Monday a bot opened a version-bump pull request in Elena's repository on github.com, and every check passed. Nobody touched it. On Wednesday someone re-ran the end-to-end suite, it failed, and Claude didn't step in as it usually does for that bot.

PR Steward, a Claude Code feature, applies a time window to pull requests from bots listed in the `steward:` block of `.claude/skills/steward/SKILL.md`. It doesn't start by itself if no check failed in the 24 hours after the pull request was last opened, reopened, marked ready for review, or pushed to. Elena's failure came about two days after the last such event, outside that window.

She can start PR Steward by hand with a new top-level comment from her account, which has write access:

```
@claude steward
```